**Does a settings change need a profile push?**

For Claude Desktop on third-party (3P), which is Claude Desktop configured for third-party inference, a changed setting has to be exported and pushed again as a profile when configuration is delivered by MDM profile. If devices instead receive the new values on their next fetch after the organization edits what its HTTPS endpoint returns, the model is a bootstrap server, and no profile goes out. When running apps notice a saved change at their next check and, for most settings, prompt for a relaunch, the change came from the Enterprise Admin Console.